The `video-sdk/linux` skill of the Zoom plugin lists system prerequisites for the Zoom Video SDK on Linux and installs them with apt. They cover build tools, GLib and LZMA development packages, several `libxcb-*` packages and other runtime libraries. A log directory is created at the end.

```bash
sudo apt update
sudo apt install -y build-essential gcc cmake
sudo apt install -y libglib2.0-dev liblzma-dev libxcb-image0 libxcb-keysyms1 \
    libxcb-xfixes0 libxcb-xkb1 libxcb-shape0 libxcb-shm0 libxcb-randr0 \
    libxcb-xtest0 libgbm1 libxtst6 libgl1 libnss3 libasound2 libpulse0
mkdir -p ~/.zoom/logs
```